**Scripting a memory store's lifecycle**

*Our integration tests create a memory store, modify it, archive it, then tear it down. What routes and permissions does that sequence touch on Claude Models on Google Cloud (Anthropic managed)?*

Each of the four steps checks its own IAM permission:

```
POST   /v1/memory_stores                             memoryStores.create
POST   /v1/memory_stores/{memory_store_id}           memoryStores.update
POST   /v1/memory_stores/{memory_store_id}/archive   memoryStores.archive
DELETE /v1/memory_stores/{memory_store_id}           memoryStores.delete
```

Archiving and deleting are distinct operations with distinct permissions, and `memoryStores.update` stands in for neither. One predefined role is enough for the whole test run, because `roles/claude.user` (Claude User) includes all four permissions, as does `roles/claude.admin` (Claude Admin). `roles/claude.viewer` includes none of them.